**How to generate an API-ready JSON body with Claude in Python**

These steps use Claude structured outputs, which make a response follow a JSON schema sent with the request, through the Anthropic Python SDK.

1. Define one small Pydantic `BaseModel` class for each inner object: `Payload` for the data, `APIError` for a single error and `Metadata` for the request ID.
2. Combine them in an outer `APIResponse` class with four fields: `status`, `data`, `errors` and `metadata`. Other `BaseModel` classes can serve as field types or as list items.
3. Declare `errors` as `list[APIError] | None = None`, which makes it optional and nullable with a default of `None`.
4. Pass the outer class as `output_format=APIResponse` to `client.messages.parse()`.
5. Read the parsed result from `response.parsed_output`.

```python
from pydantic import BaseModel

client = Anthropic()


class Payload(BaseModel):
    message: str


class APIError(BaseModel):
    code: str
    detail: str


class Metadata(BaseModel):
    request_id: str


class APIResponse(BaseModel):
    status: str
    data: Payload
    errors: list[APIError] | None = None
    metadata: Metadata


response = client.messages.parse(
    model="claude-opus-5-6",
    max_tokens=1024,
    output_format=APIResponse,
    messages=[
        {
            "role": "user",
            "content": "Write an API response: request req_2abc3def has an invalid email.",
        }
    ],
)

print(response.parsed_output)
```

Only the outer class appears in the call. The three inner classes become part of the schema because `APIResponse` refers to them: `data` is a `Payload`, each entry of `errors` is an `APIError`, and `metadata` is a `Metadata`. The user message describes the situation to report, here an invalid email on request `req_2abc3def`, while the classes describe the form of the answer.